After rotating its agents' signing key, a freight-brokerage platform had a checklist that named only MCP gateways as parties to notify. The platform also uses workload authorization grants, which involve authorization servers run by administrators on other teams.

The checklist is incomplete. In self-hosted Claude Managed Agents, agent identity signs tokens with a private key, and a receiver is a party that must have the matching published public keys. With workload authorization grants, two more parties count as receivers in a planned key change or a leak: each authorization server, and the client registration for each `client_id` setting.

The team must send every authorization server's administrator each key set that it publishes. For a planned change, the usual rule now includes these parties: the servers don't sign with the new key until every receiver has it.